**Is there a Claude plugin that stops me from quietly changing my research method after I've committed to it? I don't entirely trust my future self.**

MethodSeal, a plugin listed in the Claude marketplace, is built for that. You pre-register your methodology and then hash-seal it. From that point, a pre-tool-use hook, meaning a hook that runs before a tool call, blocks any edit to the frozen files. The block has one condition attached: an edit is allowed if the change is logged in the open first. MethodSeal therefore does not make the sealed methodology impossible to revise. It makes open logging the step that has to come before an edit to those files can go through.